**SDK defaults for TTL and `cacheScope` under SEP-2549**

SEP-2549 (created 2026-04-09, Final) adds a time to live (`ttlMs`, in milliseconds) and `cacheScope` (who may cache a response) to Model Context Protocol (MCP) list and read results. The proposal lets SDK maintainers choose to add defaults for the TTL and for `cacheScope` in their SDKs in order to simplify adoption. Providing those defaults is optional and is not required for compliance. SEP-2549 records the design as it was accepted, while the current MCP specification remains the place for authoritative requirements.